**Decision guide: prompt caching or tool search for a large tool list on Claude Platform**

A long tool list creates two separate problems in the Claude API. The definitions take up room in the context window, and they cost money each time a request repeats them. Prompt caching and tool search each answer one of these.

**Is the list large but fixed, and is cost the concern?** Use prompt caching, which stores the repeated opening part of a request (the prefix) for reuse. Stable tool definitions can be cached a single time, and thousands of later requests can reuse the cached prefix. Writing to the cache is priced 25 percent above base input pricing, and that markup is recovered on the second request that hits the cache.

**Is room in the context window the concern?** Caching will not help, because the same number of tokens stays in context. Only the price of those tokens on subsequent requests changes. Tool search is the feature that keeps definitions out of the window until Claude requests them.

**How many tools are there, and how often is each needed?** Tool search makes sense from 10 tools upward when most are not needed on every turn, or whenever baseline context usage has grown enough to notice.

**Can the agent accept a little delay?** Tool search spends one additional turn to look up a tool. That small latency cost buys a large drop in baseline context usage.

**Do both problems apply?** Use both features. Tool search loads fewer definitions, and prompt caching amortizes the cost of those that remain.